**Tidying plate-reader data with Claude**

After every run, a plate-reader export needs reshaping and flagging, which is slow for a scientist and quick for an AI. Written instructions for Claude can ask for a table of well, sample, replicate and value, a flag on each replicate more than 20% away from the others, and a summary row for each sample. They also forbid altering values and require a list of rows that couldn't be placed, and the numbers can be spot-checked against the original file. AI Fluency for Scientists (beta) on Claude Academy names this example skill "run clean-up."